**Accuracy and data freshness in an earnings update**

An earnings update is a short research report on a company's quarterly results. Anthropic's GitHub repository anthropics/financial-services includes an earnings-reviewer plugin, and the best-practices reference of its earnings-analysis skill lists what must be verified before such a report is delivered.

Five checks concern the numbers:

- Figures match the company's reported results exactly.
- The math holds in every calculation.
- Changes to estimates are calculated correctly.
- The valuation math is accurate.
- The charts agree with what the text says about them.

A second group covers factual details. Neither the ticker symbol nor the company name may contain a typo. Dates have to be current and accurate, and each reference to a quarter or year has to be the right one. Year notation must be correct as well, with "A" marking an actual figure and "E" marking an estimate.

The timeliness checklist deals with whether the inputs belong to the right period. It directs Claude to confirm that all data comes from the latest quarter by actively searching for recent earnings instead of relying on its knowledge cutoff, the point at which its training knowledge ends. Nothing outdated may appear in the report, and the earnings release being analyzed should be dated within the last 1-3 months, not 6+ months ago.

One further timing rule applies to consensus estimates, the analyst expectations against which a beat or miss is measured. The consensus used in the report must be the pre-earnings one, and post-earnings figures do not satisfy the check.